**A conversation about a missing plugin ID**

Priya and Tom were scripting plugin changes with the Claude Tag API, a beta limited to Claude Enterprise organizations. They needed to add a plugin to several Claude Tag Bundles, which load plugins for Claude in Slack.

**Tom:** I listed plugins with the Plugins API and this one isn't there.

**Priya:** Who published it? If we did, filter by `owner_type=organization` and take its `id`. If Anthropic did, the Plugins API doesn't list it.

**Tom:** It's Anthropic's. How do I get the ID?

**Priya:** Choose a Bundle that should run the plugin anyway. Read its plugins, add the plugin to that Bundle in claude.ai, then read again. The new entry is your ID. A read looks like this:

```json
{
  "type": "bundle_plugins",
  "bundle_id": "capp_011CZkZjLP1cWxj5EtMmdgbq",
  "plugin_ids": ["plugin_01Hq3vX8kZcN2mB7pR4tY9wL"]
}
```

Compare `plugin_ids` across the two reads. You want the value beginning with `plugin_`; the one beginning with `capp_` identifies the Bundle.

**Tom:** Must I repeat that for every Bundle?

**Priya:** No. The ID you find works with other Bundles too.

**Tom:** Then having an ID means the API will add the plugin?

**Priya:** Not always. It refuses a plugin that doesn't meet the conditions for adding plugins.

**Tom:** And if I remove one by mistake while experimenting?

**Priya:** You may not be able to undo it through the API. Some removed plugins can't be added back, such as one limited to a group of members. In an organization with restricted changes, it might be impossible to add back any of them.